**Any hard numbers on what `defer_loading` saves as a tool catalog grows?**

Yes, from an Anthropic measurement on an earlier Claude model. An issue-triage agent ran with its own two tools plus a catalog of real definitions from public MCP servers, up to 502 tools in total.

With every definition loaded, the run cost climbed from $0.55 to $1.02 at 502 tools, tracking the schema tokens on each request. With the extras marked `defer_loading` behind tool search, which loads definitions only when needed, the cost stayed flat at $0.56 at every catalog size.

Accuracy fell in the same range under both setups, and that model never called a wrong tool. At that scale, unused definitions cost money rather than correctness.